Engineers who modernize legacy scientific code have to find their way through old codebases, produce robust code for GxP-regulated environments, and spot compliance issues during pull request reviews. Anthropic says one of its products helps with all three, and that the same product speeds up bioinformatics pipelines and handles validation of scientific software under GxP requirements. The product is Claude Code.